**Allow layers in Claude Tag**

The allow layers are three settings, one of which must allow a host before Claude can send it a network request from a channel's isolated sandbox. Network requests include API calls, `curl` fetches, and package installs. A domain entry, a hostname in a bundle that applies to the channel, passes requests with no credential. A connector passes requests matching its allowed websites with its credential attached, unless a domain entry takes priority, as one can over a federated connection. The channel's environment, through its network access setting, passes requests with no credential.